A recruiter juggling dozens of candidate emails has started approving Claude's pop-ups on reflex, and is tempted to get rid of them. For anything in Claude Cowork that sends, posts or shares, he should stay in "Ask before acting," the permission mode in which Claude requests confirmation before taking such actions. Staying in the mode only helps if he reads what appears. Most mistakes in Cowork do not come from safeguards failing. They come from someone clicking through a confirmation for an action that wasn't quite the one intended, such as the right message headed to the wrong candidate. The dialog shows up because the action matters, so he should check that it describes what he meant before he approves it.